**Q: Same tokenizer, same context window, lower price. So my Claude Fable 5 cost dashboards and old prompts should just carry over to Claude Fable 5.2, right?**

The tokenizer, context window and output limits do match, but treat your old measurements as out of date. Three follow-up tasks belong in the migration from Claude Fable 5 to Claude Fable 5.2:

- **Effort sweep:** run your own evals again across the effort levels, the setting that controls how deeply the model thinks.
- **Baselines:** measure cost and latency afresh on Claude Fable 5.2.
- **Instructions:** review the system prompts, skills and other instructions that you carry over, because they were designed for earlier models.